**Bash permission and sandbox changes in Claude Code 2.1.326**

Bash permission checks in Claude Code were improved in version 2.1.326: some commands now ask first, and where no one can answer they are refused. The Bash sandbox's protections were improved on three platforms, namely macOS, Linux and WSL. On Linux, the sandbox instructions given to Claude were also updated, and they now explain that a server is reachable only from the command that started it.